**Gym managers want files they can open in office software**

Regional managers at a fitness chain keep copying chat answers into slide decks and spreadsheets by hand. The developer of their reporting tool, built on `claude-sonnet-4-6`, wants the assistant to handle those formats itself, and the managers would like the same help outside the tool.

Anthropic provides pre-built Agent Skills, ready-made packages of instructions and resources, for common document tasks in four formats: PowerPoint, Excel, Word and PDF. They are available on the Claude API, on claude.ai and on some cloud platforms, so the reporting tool and a manager working in claude.ai can both use them.

In the tool's Messages API requests, the developer lists each wanted Skill's `type` and `skill_id` in `container.skills` and includes the code execution tool. A move to a cloud platform calls for an availability check first, since only some offer them.